# Code Review: Claude Code Deny Rules Missing from Worktree Sessions

**Change under review.** A pull request adds `packages/api/.claude/settings.json` so that all developers in the API package share one Claude Code configuration:

```json
{
  "worktree": {
    "sparsePaths": [".claude", "packages/api", "packages/shared"],
    "symlinkDirectories": ["node_modules"]
  },
  "permissions": {
    "additionalDirectories": ["../shared"],
    "deny": ["Read(./**/dist/**/*)", "Read(./**/build/**/*)"]
  }
}
```

**Comment 1, approved.** The file stands on its own, which is required: settings in a subdirectory must be self-contained and cannot rely on layering over a root file. Committing it gives the whole package identical sparse paths, access to `../shared`, and exclusions.

**Comment 2, approved.** `sparsePaths` decides which directories get checked out when Claude creates a worktree. With these three entries, a worktree will contain `.claude/`, `packages/api/`, and `packages/shared/`, along with root-level files.

**Comment 3, change requested.** The deny rules will not apply inside those worktrees. When a session started in `packages/api/` creates a worktree, the working directory there is the worktree root, so this package-level file does not load. Losing `additionalDirectories` does no harm, since the sibling packages are reachable inside the worktree without it. Losing the `Read` deny rules matters, because they are what keeps Claude from opening build output. Please add a second copy to the repository root's `.claude/settings.json`:

```json
{
  "permissions": {
    "deny": [
      "Read(./**/dist/**/*)",
      "Read(./**/build/**/*)"
    ]
  }
}
```

Keep both copies. The package file serves sessions started directly in `packages/api/`, and the root file applies the rules across the worktree.